**Q: Does the model choice matter for the auto permission setting in claude-agent-sdk-typescript workflows? I recall older models being a problem.**

You recall correctly. The CLAUDE.md of anthropics/claude-agent-sdk-typescript says that workflow steps running the Claude Code action with `--permission-mode auto` should use `claude-opus-4-6` or a newer model. On a model older than `claude-opus-4-6`, Claude Code falls back to its default permission mode. Auto permission mode is one of the repository's three protections for jobs that call Claude: under it, a tool call that needs permission and is not covered by the allowed tools runs only if Claude Code's safety review passes it. A step on an older model ends up in the default mode instead.